# Adoption brief: planning for Claude Opus 5.6 and Claude Sonnet 5.6

Teams that replay thinking blocks through the Claude API should separate what is stated for the 5.6 models from what has been seen. The 5.6 rules below have not yet been observed directly, so verify them in your own tests.

**Edits.** The prefix check confirms that the conversation before a thinking block is unchanged. Claude Opus 5.6 and Claude Sonnet 5.6 are subject to it on every account, as Claude Fable 5.2 and Claude Mythos 5.2 are. Those two 5.2 models follow the Claude Fable 5.1 prefix-check behavior with one exception: leaving `prefix_mismatch_behavior` unset gives no record-only mode, and a failed check is a 400.

**Accounts.** A 5.6 block works only in the account that produced it or in a linked one. The same binding covers Claude Haiku 5.5 (carried over from Claude Sonnet 5.5), Claude Fable 5.2 and Claude Mythos 5.2. For those three, the drop is reported as `organization_binding_mismatch` on the Claude API and, where offered, Google Cloud Vertex AI.

**Incoming conversations.** The two models differ in whose reasoning they inherit:

| Blocks produced by | Claude Opus 5.6 | Claude Sonnet 5.6 |
|---|---|---|
| Opus 5.5, Sonnet 5.5, Haiku 5.5, Opus 5, earlier Opus, Sonnet and Haiku models | reads | reads |
| Fable 5.2, Mythos 5.2 | reads | does not read |
| Sonnet 5.6 | reads | its own |

If live conversations already contain Claude Fable 5.2 or Claude Mythos 5.2 turns, Claude Opus 5.6 keeps that reasoning. Claude Sonnet 5.6 would answer without it: the blocks are dropped for that request and the request succeeds.